`user.interrupt` gets priority in the Claude Managed Agents (beta) event queue. Ordinary user events are stored on the server and handled in order, but an interrupt moves ahead of any pending user messages and puts the session into `idle`. One state cancels this effect: if the session is paused at its budget (`stop_reason: budget_reached`), the platform accepts the interrupt and ignores it.